**Does Claude keep its own copy of our drawings?**

An architecture firm's IT generalist, Tobias, wants project leads to ask Claude about specifications stored in SharePoint. He wonders whether Claude first builds a duplicate library of those files.

For work or school accounts, Claude's Microsoft 365 connector operates as a secure proxy between Claude and Microsoft 365. The original documents, emails and files remain in the firm's tenant. The connector retrieves data only on demand, during active queries, and doesn't cache file content.

One exception belongs in Tobias's explanation to the leads. For some files and email attachments, Claude can request the original through the connector and save a copy outside Microsoft 365, either in the cloud environment or on the computer where Claude is running. That capability is rolling out gradually and isn't available to every organization.